**Routing messages to a session without a mapping table**

No table links conversations to agent sessions in the Chat SDK × Claude Managed Agents quickstart (`managed-agents/chat-sdk` in anthropics/claude-quickstarts). The order of operations makes one unnecessary. First the browser page calls `POST /api/sessions`, which runs `sessions.create()` against the Managed Agents API. The session ID that comes back becomes the `threadId` given to `useChat`. When a message arrives, the server-side bridge between Vercel's Chat SDK and Managed Agents pulls that session ID back out of the thread ID and uses it as is. The function that does the decoding is `adapters.web.decodeThreadId`.